Ingrid develops on Windows with PyCharm, but her tools, including the Claude Code CLI, live in an Ubuntu distribution under WSL. She opens a Linux shell by hand each time and wants the editor to start the assistant for her.

The Claude Code plugin for JetBrains IDEs lets her define what it launches. Its options are under **Settings → Tools → Claude Code [Beta]**, where **Claude command** takes a custom command for running Claude. As a WSL user, Ingrid enters:

```text
wsl -d Ubuntu -- bash -lic "claude"
```

Anyone whose WSL distribution has a different name replaces `Ubuntu` with that name. The same field accepts other commands, for example plain `claude`, a full path such as `/usr/local/bin/claude`, or `npx @anthropic-ai/claude-code`.